**Q: Is there a recording where Anthropic's own sales development people show how they use Claude? Who runs it?**

There is. "Claude for Business Development Representatives" is an Anthropic webinar available on demand, and it shows the Claude Cowork workflows that Anthropic's business development team runs every week. Two speakers present it: John Albert, who works in Sales Development at Anthropic, and Taylre Duarte, who is Head of Global Sales Development at Anthropic. Albert and Duarte walk through two workflows from their team. One drafts inbox replies automatically for a rep to sign off on, and the other is an overnight sweep that checks accounts for warm signals such as hiring intent and funding news.